# Worked Example: Reviewing a Fix in anthropic-sdk-rust

Suppose a contributor to Anthropic's anthropic-sdk-rust repository opens a PR fixing how a hand-written helper reports a bad option value. A reviewer applies the shared client-library rules in the repository's CLAUDE.md.

*The patch touches one way of sending the request.* The guide notes that hand-written logic often exists in several copies, such as one for each way to send the same request. The reviewer asks for the other copies to be fixed in this PR, and notes that an internal helper holding the shared logic beats keeping copies in step.

*The patch adds an error type.* Existing types are reused first. A separate type is acceptable for a family of related failures, and a failure that callers may handle separately needs a type or value they can match on. The reviewer also confirms that the original error is kept as the cause.

*One vague message covers three checks.* Each failed check needs its own message naming the option, where the value came from, and the fix, with the actual value included unless it is a secret.

*The patch branches on an error's wording.* The reviewer rejects this, because error text changes without notice.

*A default differs from the other SDKs, and a code comment explains why.* Behavior should match across SDKs: helper and option names, defaults, wire values, retry rules, credential precedence and environment variables. If the divergence stays, it is recorded in the PR description rather than in a comment. Structure, naming style and API shape remain Rust's own.